An access bundle determines where Claude Tag can use an authorization server connection, the setup in which Claude trades a short-lived identity token for an access token from an OAuth 2.0 server you run. Claude uses the connection in the channels where its bundle applies, subject to the limits for channels with guests and for Slack Connect channels. A bundle created inside the **Connect an authorization server** dialog starts out applying nowhere. Until an admin chooses places for that bundle, no channel can use the connection.